**`anthropics/claude-code-action` and @claude mentions**

`anthropics/claude-code-action`, the Claude Code action and GitHub app, is where the README of the Claude Code Base Action sends people who simply want to tag @claude in issues and pull requests out of the box. The base action, `anthropics/claude-code-base-action`, serves a different role: it runs Claude Code in GitHub Actions so that developers can build custom workflows of their own.